**Telling tool calls apart in a beta Claude Messages API response**

Calls to server tools like `web_search`, `web_fetch` or `advisor` show up in the response `content` with an `id`, a `name`, an `input` and possibly a `caller`; their block type is `server_tool_use`. The `tool_use` block type has those same four fields and adds one more. When the tool belongs to a toolset, the family it comes from is reported in the optional, nullable `toolset_name`, whose value has between 1 and 64 characters and fits the pattern `^[a-zA-Z0-9_-]+$`.